**`page`, `next_page` and `prev_page` on Bedrock List Sessions**

`next_page` and `prev_page` are the opaque pagination cursors returned by the beta List Sessions endpoint for Managed Agents on Amazon Bedrock (`GET /anthropic/v1/sessions`). Both begin with `page_`. `next_page` points to the following page and is null or omitted when there are no more results. `prev_page` points backward and is null or omitted on the first page. The `page` query parameter takes a cursor from a previous response.

```http
GET /anthropic/v1/sessions?page=page_N
```